Limiting Claude to no more than one tool call per response is possible in the Messages API but not in Managed Agents, where parallel tool use is always on. Messages API requests allow multiple calls unless told otherwise. The setting that changes this is `disable_parallel_tool_use`, nested in `tool_choice`, as in this Python SDK request:

```python
client = Anthropic()

response = client.messages.create(
    model="claude-opus-5-6",
    max_tokens=1024,
    tools=[
        {
            "name": "get_weather",
            "description": "Get the current weather in a given location",
            "input_schema": {
                "type": "object",
                "properties": {"location": {"type": "string"}},
                "required": ["location"],
            },
        }
    ],
    tool_choice={"type": "auto", "disable_parallel_tool_use": True},
    messages=[{"role": "user", "content": "What is the weather in San Francisco and New York?"}],
)
```